**Q: My app has lots of end users, and each one has their own credentials. Does Claude Managed Agents have something for authenticating per user, or is it one set of credentials for everybody?**

The feature to look at is vaults. In Claude Managed Agents, which is in beta, vaults handle authentication by letting you register per-user credentials when you create sessions. That fits an app like yours, where the credentials belong to individual users.

The timing to remember is session creation: that is when the per-user credentials are registered. Vaults address a different need from outcomes, another Managed Agents feature. An outcome defines what the finished work should look like and has a grader check it against a rubric, while vaults deal with authentication.